"Active (legacy)" is the status that Claude Opus 4.8 holds in Anthropic's model lifecycle. Two dates frame it. The model was released on May 28, 2026, and its retirement will happen no sooner than May 28, 2027, one year later to the day. The second date is a lower bound and not an announced shutdown day, so it says only that Claude Opus 4.8 will not be retired before then.